The second-address option for the Business Associate Agreement (BAA) on Claude Platform on AWS sends a copy of the acceptance record to one more recipient. The primary record goes to the email address from account setup. The extra address has to be entered before accepting and has to share that setup address's domain. When the account setup address belongs to a public email provider, the option isn't available. If any workspace has a customer-managed encryption key, Anthropic might not email the record at all.